**Don't filter blocks when saving Claude's turn**

It may look tidy to save only the text and tool calls from each response when building conversation history. In an async tool loop on the Claude Messages API, that filtering would drop thinking blocks, which a response can contain. Keep every block when the response goes into `messages`. The sample Python async tool loop shows the practice: it may display just part of a response, but what it stores is the whole `content`.